`skill_id` is the first path parameter of the Claude API's Get Skill Version endpoint, `GET /v1/skills/{skill_id}/versions/{version}`. Its type is string, and it is the unique identifier for the skill whose version is being requested. The example response shows an ID such as `skill_01JAbcdefghijklmnopqrstuvw`, but the format and length of these IDs may change over time.